`$client->messages->create()` in the Anthropic PHP SDK sends a cached system prompt when its `system:` argument carries the prompt cache marker. That argument takes an array of text blocks, and `cacheControl` belongs on the last one. In this Claude Opus 5.6 request the array holds a single block, so the marker goes there:

```php
$message = $client->messages->create(
    model: 'claude-opus-5-6',
    maxTokens: 16000,
    system: [
        ['type' => 'text', 'text' => $longSystemPrompt, 'cacheControl' => ['type' => 'ephemeral']],
    ],
    messages: [['role' => 'user', 'content' => 'Summarize the key points']],
);
```